An infrastructure administrator is reviewing a deployment plan: one long-lived virtual machine shared by all agent sessions, with a mounted team drive, open internet access, and the agent's program and API key installed on the same machine for convenience.

Nearly every item conflicts with safe use of the beta computer toolset in the Anthropic TypeScript SDK (`computer_toolset_20260801`), which lets a model operate a desktop through a driver the team writes. Screen content can steer the model, so the desktop must be isolated unless the machine is a throwaway. She rewrites the plan:

- Run the desktop in one container or VM per session.
- Give it no credentials and no host mounts.
- Allow egress only to the hosts that the task needs.
- Keep the model loop, the toolset and the API key outside it.

She also gates consequential actions with the `confirm` callback and treats the screen as untrusted.